A long page can produce a very long tool result, because the Anthropic TypeScript SDK does not truncate what a reading member of the browser toolset returns. Limiting that text is the driver's job in members such as `get_page_text`. For actions like a click, the limit on returned text is one line. In both cases the string is meant for the model. To find out what type a given member of `browser_toolset_20260801` must return, check its signature in `BetaAbstractBrowserToolset20260801`, the beta base class that a driver extends.